# Worked example: turning Managed Agents HTTP requests into Python SDK calls

A script makes raw requests against a Managed Agents session, and we are porting it to the beta `client.beta.sessions` namespace of the Anthropic Python SDK. URLs put the session ID before the nested item's ID. SDK methods for a single nested item reverse that order, taking the item's ID first and `session_id` as a keyword-only argument.

**Session events.** POST and GET on `/v1/sessions/{session_id}/events`, plus GET on `/v1/sessions/{session_id}/events/stream`, become:

```python
client.beta.sessions.events.send(session_id, **params)
client.beta.sessions.events.list(session_id)
client.beta.sessions.events.stream(session_id)
```

In order, these return `BetaManagedAgentsSendSessionEvents`, `SyncPageCursor[BetaManagedAgentsSessionEvent]` and `BetaManagedAgentsStreamSessionEvents`.

**Thread events.** GET `/v1/sessions/{session_id}/threads/{thread_id}/events` maps to `list`, and GET `/v1/sessions/{session_id}/threads/{thread_id}/stream` maps to `stream`. The thread's stream path ends in `/stream` directly, unlike the session's `/events/stream`.

```python
client.beta.sessions.threads.events.list(thread_id, session_id=session_id)
client.beta.sessions.threads.events.stream(thread_id, session_id=session_id)
```

The stream call returns `BetaManagedAgentsStreamSessionThreadEvents`. No `send` method exists at the thread level.

**One resource.** GET, POST and DELETE on `/v1/sessions/{session_id}/resources/{resource_id}` become:

```python
client.beta.sessions.resources.retrieve(resource_id, session_id=session_id)
client.beta.sessions.resources.update(resource_id, session_id=session_id, **params)
client.beta.sessions.resources.delete(resource_id, session_id=session_id)
```

Their return types are `ResourceRetrieveResponse`, `ResourceUpdateResponse` and `BetaManagedAgentsDeleteSessionResource`. A request for the whole resource collection has no item ID, so it ports to `client.beta.sessions.resources.list(session_id)` with the session ID positional.